**Q: I type `TEXTJOIN` in Excel with no prefix, so I can write it the same way through openpyxl, right?**

No. According to Anthropic's xlsx skill, a bare `TEXTJOIN` written with the Python library openpyxl yields `#NAME?`. Excel stores post-2007 function names with an `_xlfn.` prefix and hides that prefix in its user interface, while openpyxl copies your formula into the file's XML verbatim. You therefore have to supply the prefix yourself.

The skill lists six post-2007 functions that work once prefixed:

```
_xlfn.TEXTJOIN
_xlfn.CONCAT
_xlfn.IFS
_xlfn.SWITCH
_xlfn.MAXIFS
_xlfn.MINIFS
```

Each of the six produces `#NAME?` when written without `_xlfn.`.